Token injection by the git proxy is how Claude Managed Agents (beta) authenticates traffic to a mounted GitHub repo. The proxy operates on Anthropic's side. `git pull`, `git push` and GitHub REST calls aimed at the attached repository are routed through it, and it adds the GitHub Personal Access Token from the resource's `authorization_token` once the request has left the sandbox. The container never holds the token, so nothing running inside it, agent-written code included, can read or exfiltrate it.